Schemas for two kinds of Claude API resource files sit under `https://platform.claude.com/schemas/ant/beta/`: `memory_store.json` for memory stores and `environment.json` for environments. To tell the YAML language server which one applies, put the URL in a comment at the top of the file that `ant apply` (CLI 1.30.0 and up) will read. For a memory store, that `yaml-language-server` comment looks like this:

```yaml
# yaml-language-server: $schema=https://platform.claude.com/schemas/ant/beta/memory_store.json
name: Review notes
```